**Which thread errors must application code catch?**

Two errors reach code that uses Anthropic's SDK helper for message threads (beta) unless it is configured otherwise. One is `thread_fingerprint_mismatch`, the 400 returned when a fixed field such as `model` changes mid-thread. The other is `thread_unsupported_request`. The second can be turned into a fallback, where the refused turn and the rest of the conversation are sent as ordinary unthreaded Messages API requests. That option is `continue_unthreaded`, written `unsupported_request_behavior="continue_unthreaded"` in Python and spelled differently per language.

```typescript
const thread = client.beta.messages.thread({
  model: "claude-opus-5-6",
  max_tokens: 16000,
  unsupportedRequestBehavior: "continue_unthreaded",
});
```